**The SDK tool runner and async tools**

The tool runner in the Claude SDKs isn't available with async tools, which are tools whose calls can keep running and accept results later in the conversation. An application that uses async tools needs its own async tool loop. That loop calls the Messages API directly instead of going through the tool runner.